**Q: I inherited a big ActiveCampaign contact list and have no idea what shape it's in. Is there a quick way to check it from Claude?**

The ActiveCampaign plugin for Claude includes a slash command for this purpose:

```
/audience-health
```

It analyzes three aspects of the audience: contact list health, engagement levels and data quality. Along with that analysis, /audience-health gives cleanup recommendations, so the result covers both the current condition of the list and suggestions about what to tidy. It is one of five slash commands that come with the ActiveCampaign plugin.